Owen writes onboarding notes for a support team. Some colleagues use Claude Desktop, others use Claude in a browser, and his single instruction "open the preferences" has left both groups hunting through menus before they can connect an outside service.

His notes need two routes to Claude's Settings page. In Claude Desktop, the shortcut is `Ctrl+Comma`. Alternatively, a user clicks the top-left menu icon, hovers over "File" and selects "Settings". In the browser, macOS users can press `⌘⇧,`, or a user can click the profile icon and choose "Settings" from the menu. From either route, clicking "Connectors" in the sidebar leads to Custom Connectors, which link Claude to remote MCP (Model Context Protocol) servers hosted on the internet.